The commerce-builder plugin for Claude Code, part of Anthropic's anthropics/commerce-agents repository, has four commands: `/scaffold-commerce-agent`, `/add-commerce-flow <flow>`, `/author-commerce-evals` and `/review-commerce-agent`. The first scaffolds a new shopping or merchant agent, the second adds one flow to an existing agent, the third builds the eval suite, and the fourth compares an agent that is already running with the reference.